A small agency configures Claude Desktop by having a script copy one settings file onto each laptop. The owner believed that shell commands in the Code tab were cut off from the internet, until one fetched a package without complaint.

In third-party (3P) deployments, Claude Desktop v4.16336.0 (2026-11-03) changed the Code tab on devices whose only configuration is a local file, including a file copied there by a script. With `coworkEgressAllowedHosts` unset and `blockReadsOutsideWorkingDirectories` off, shell commands can reach the network.

Leaving the key out is different from giving it an empty list. To block network access, the owner sets `coworkEgressAllowedHosts` to an empty list in the file. That block holds only where Claude Code's sandbox runs.